**Q: What's the overall workflow for problem inversion in Anthropic's Bio-Research plugin, and what happens first?**

The Problem Inversion Strategies reference lays out four phases: identify your obstacle, select a strategy, apply the strategy, and evaluate alternatives. Phase 1 asks for a description of what is blocking you, plus two classifications. One is the obstacle's type, which can be technical, biological, competitive or interpretive. The other is its severity, rated as run-of-the-mill, existential or end-stage. After that, you choose among the reference's three inversion strategies, work through the relevant framework with your specific situation, and assess each alternative you generated.